**Q: We're one major version behind on a Zoom SDK. My understanding is that we still get security fixes but nothing else. Correct?**

Correct, going by the version support policy in the SDK Upgrade Guide of the partner-built Zoom plugin, in Anthropic's knowledge-work-plugins repository. The guide describes three tiers of support for Zoom SDK versions. The latest version gets full support. The previous major version, which is where your app sits, gets security fixes only. Anything older gets no support, and the guide recommends upgrading in that case. To see which version is currently the latest, the guide points to the official Zoom changelog at https://developers.zoom.us/changelog/, which lists the latest SDK versions and release dates.